A Ruby developer choosing how to build on Claude has the Claude API available through Anthropic's Ruby SDK, but no Ruby edition of the Agent SDK yet. For work involving tools, the Ruby SDK does include a tool runner, currently a beta feature. It is reached from the client through the beta messages interface, with the method `client.beta.messages.tool_runner()`.